A marketer at a meal-kit company wants a promo in which one person speaks to the camera across three clips, and she asks whether each clip needs its own starting picture. The QuickDesign skill calls this a pure talking-head segment: the model talks or voices over, with no major prop or pose change from the previous segment. Its instruction for that case is "No new image. Reuse the source reference image." The reference image is the picture that locks identity, wardrobe, location aesthetic and lighting feel, and here a single one works for the whole video. The cost is 0 image edits.

The skill describes this as the typical case, such as a UGC promo where the model just speaks across segments. It is the first check in a decision tree that the skill says to walk through for each segment before drafting prompts.